**Server-managed settings are missing from my `resolveSettings()` output. Bug? (TypeScript Agent SDK)**

It's expected behavior. `resolveSettings()` previews effective Claude Code settings, but it doesn't fetch server-managed settings on its own. To include them, supply the payload from `/api/claude_code/settings` through `options.serverManagedSettings`, a `Settings` value that defaults to `undefined`.

```typescript
import { resolveSettings } from "@anthropic-ai/claude-agent-sdk";

// payload holds the settings from /api/claude_code/settings
async function preview(payload) {
  return resolveSettings({
    cwd: "/path/to/project",
    serverManagedSettings: payload,
  });
}
```

Non-restrictive keys in the payload pass through without filtering. If you leave the option out, the snapshot omits the server-managed settings and can differ from what a live `query()` session applies. `resolveSettings()` is alpha, and its API may change before stabilization.